`commands/cancel-ralph.md` is a command file in the Ralph Loop plugin, which lives at `plugins/ralph-loop` in the GitHub repository anthropics/claude-plugins-official. Its frontmatter gives it this description:

```yaml
description: "Cancel active Ralph Loop"
```

The command cancels a running Ralph loop in Claude Code. A Ralph loop is an iterative development loop in which the plugin's Stop hook blocks Claude's attempts to exit and feeds the same prompt back, repeating until the task is complete.